**New to this. Can someone give me a curl command that deletes an RBAC group with the Claude API?**

Set `RBAC_GROUP_ID` to the group's ID and `ANTHROPIC_API_KEY` to your key, then run:

```bash
curl https://api.anthropic.com/v1/organizations/rbac_groups/$RBAC_GROUP_ID \
    -X DELETE \
    -H 'anthropic-version: 2026-10-21' \
    -H "Authorization: Bearer $ANTHROPIC_API_KEY"
```

The `-X DELETE` flag sets the HTTP method, and the key travels as a Bearer token in the `Authorization` header. The `anthropic-version` header is optional here. This command calls the beta Delete RBAC Group endpoint, which is available to Claude Enterprise organizations only. It cannot delete a group provisioned by an identity provider (source type `"scim"`) while a directory is connected.